A beekeeping-supply retailer is adding a hive-care question box to its storefront, and the company has chosen Claude Platform on AWS. The developer remembers from a hobby project that keys came from the API keys page of the Claude Console (`platform.claude.com/keys/api-keys`), so she heads there first.

That page creates Developer API keys, the personal, service account and legacy workspace keys sent with requests to the Claude API. Her project is a special case. Claude Platform on AWS uses its own keys, and they are created in the AWS Console.

She goes to the AWS Console to create the key for the question box. For how to send it with a request, she follows the "API key authentication" instructions for Claude Platform on AWS.